**What token budget should I pair with adaptive thinking on the Claude API? And what else do I set so that Claude reasons between tool calls?**

Neither needs anything from you. Adaptive thinking has no token budget to tune, because Claude determines the thinking depth itself on each request. Interleaving, which means thinking in between tool calls, happens automatically. The setting is:

```
thinking: {type: "adaptive"}
```

Take an agent that reads a customer profile, looks up orders, and then checks inventory. With adaptive thinking on, Claude can think between those calls without a separate switch, and it chooses the depth. Check that your Claude model supports adaptive thinking first.